**What visited sites see, and what end users must be told**

A website that Claude opens sees the network identity of the developer's executor, the component that drives the browser. In the other direction, the API receives a page's content solely through tool results sent back by the application. Both facts follow from the browser being hosted in the developer's own environment, which is how Claude's browser use tool works. Products that offer it should first explain the relevant risks to end users and get their agreement.